Claude Ultra is a subscription plan from Anthropic that comes with $200 a month in API credit for the Claude Platform. The credit was announced on October 7, 2026, and it lets an Ultra subscriber run apps and agents of their own on the platform with no payment method added.